Calling `generate_tool_call_response()` on a Python tool runner, or `generateToolResponse()` on a TypeScript one, executes the current turn's tool calls even if that turn stopped with `schema_enforcement_failed`. Models later than Claude 5.5 can return that stop reason when output doesn't match your schema. Guard the method in the beta Claude SDK runner so it is called only at `tool_use`, and apply the same check to tools you run by hand.

```python
for message in runner:
    if message.stop_reason == "tool_use":
        tool_response = runner.generate_tool_call_response()
```